Agent Feedback in the Claude Cookbook "Tool evaluation" sample report (September 2025) goes beyond documentation and suggests changes to what the example `calculator` tool can do. The agents, run by a loop that the recipe configures with `claude-sonnet-4-6`, proposed supporting common functions such as `round()`, `sqrt()`, `sin()` and `cos()`, along with the `math` module. One also suggested accepting multiple syntax styles for common operations like exponentiation, since the tool takes `**` and rejects `^`.